**Only 20 invites come back**

*Plain HTTP call to `/v1/organizations/invites` for our Claude Enterprise org. We have hundreds, I see 20. Is there a `page=2`?*

Twenty is the default `limit`, and Admin API member and invite lists page by ID, not by page number. You can raise `limit` as high as 1,000. To move through the list, add either `before_id` or `after_id`, never both, taking the value from the `first_id` and `last_id` fields of the previous response:

```
GET /v1/organizations/invites?limit=1000
GET /v1/organizations/invites?limit=1000&after_id={last_id}
```

Keep going until a response has `has_more` set to `false`. Group and custom-role lists work differently and use an opaque cursor.